**We run Claude Code through Amazon Bedrock and I keep hearing about the Claude apps gateway. My impression is that it only adds single sign-on. Is that all it does?**

No, single sign-on is one of four capabilities. The Claude apps gateway gives Claude Code deployments corporate SSO login, so developers sign in with their company identity. It also provides centrally enforced policy, role-based access, and per-user cost attribution, which ties spending to the individual who incurred it. The gateway is self-hosted, and these features are offered for Claude Code running on Amazon Bedrock, Google Cloud, or Microsoft Foundry, so a Bedrock setup like yours is one of the supported cases.